**Q: Which error should I catch when a Claude safety classifier blocks a request?**

There's no error to catch. Some Claude models have safety classifiers that can decline a request, and Claude Platform calls this a classifier refusal. The decline comes back as a normal response, so code that only watches for API errors will treat the call as successful and never notice it.

Handle it where you process responses. Keep in mind that the behavior applies to some models, not all of them. If you would like a refused request to be tried on another model, the platform has two features for that: server-side fallback, where the API does the retry, and client-side fallback, a middleware in the Anthropic SDKs.